**Before I create an encryption key for Claude Platform, what should I check on the workspace side?**

Look at how the workspace handles data retention. A customer-managed encryption key (CMEK) attaches only in two cases:

- The workspace is on **Standard data retention**, which is 30 days.
- The workspace uses Enterprise Frontier Safeguards (EFS), which is in beta.

CMEK encrypts stored data, so the workspace has to have some. With EFS, that is the Sealed Safety Data, which Anthropic encrypts under your key before writing it to your bucket. A workspace on legacy zero data retention (Legacy ZDR) doesn't qualify, since Anthropic doesn't store its prompts or responses. Choose the workspace carefully too: once the key is attached, data retention can't be turned off for it.